# Browser or code: two routes into a self-hosted Claude Managed Agents server

A self-hosted Claude Managed Agents server can be used through its console, a webpage that it serves by default, or through its API from code or the `ant` CLI. Both do the same work.

| Question | Console | API |
|---|---|---|
| What does the person need? | A browser, with no SDK or CLI | Code or the `ant` CLI |
| What limits visibility? | The person's role | The person's role |
| Does it still work with the console turned off? | No | Yes |

## What the browser route covers

The console creates agents, runs sessions, and manages environments, credential vaults, memory stores, and skills. A new agent starts at **Agents** in the sidebar: **Create agent**, a starting point such as **Blank agent**, a name, and **Create agent** to confirm. From the agent's page, **Start session**, an environment, and **Create session** lead to the session's page, which has a message box at the bottom.

## Mixing the routes

A session that an application started through the API opens from **Sessions** in the sidebar, provided the role allows it. Administrators see everything on the server. The `developer` and `user` roles see only the agents, sessions, vaults, memory stores, and skills created under their own sign-in. Agents and sessions made with the server API key appear to administrators alone.

## Keeping only the API

A team that works purely from code can stop serving the console. The setting goes in the `console` section of the settings file, which is added if missing:

```yaml
console:
  serve: false
```

Restart the servers afterward. Agents and sessions continue to work through the API.